Diego's deployment pipeline runs many times a day and applies the same organization settings on every run. Worried that asking for something already switched on would fail the build, he wrapped the step in a flag file that remembers whether it ran before.

The flag file can go. With the Claude API's Update Compliance Settings endpoint, `POST /v1/organizations/compliance_settings` (beta), a request that sets `state` to the value it already has succeeds and leaves the resource unchanged. If the Compliance API is already enabled, this body can be sent again without changing anything:

```json
{"state": {"type": "enabled"}}
```

The same holds for `disabled` when the Compliance API is already off. General HTTP errors remain possible on any call, so Diego keeps his ordinary error handling and removes only the check for repeated runs.